A genealogy app runs Claude Fable 5 through many archive lookups. To show activity, the developer hard-coded captions such as "Searching records" for each tool. The captions feel canned, yet displaying the model's full reasoning would be far too much.

On September 1, 2026, `thinking.display` gained a third value, `"updates"`, in beta with the `thinking-display-updates-2026-08-18` header. Under this value, reasoning comes back with an empty `thinking` field, just as it does under `"omitted"`. The difference is that the short progress updates which Claude Fable 5.1, Claude Mythos 5.1, and Claude Fable 5 write between tool calls come back as text.

The app sends the header, sets `thinking.display` to `"updates"`, and shows the returned text in place of its captions. It should expect at most one `thinking` block before a tool call.